Some Claude for M365 tools send model requests of their own, apart from the main conversation: PowerPoint slide workers, visual checks of slides and documents, and the check that Word's `explain_edits` tool runs. For token accounting in an OpenTelemetry collector, each completed request of this kind reports `input_tokens`, `output_tokens` and `model`. Queries should treat `stop_reason`, `max_tokens`, `cache_read_tokens` and `cache_creation_tokens` as optional, since their presence varies by tool, and should expect `error.name` when a request fails. Each such request is recorded as one `CLIENT` span named `agent.subagent_stream`.